At the end of an afternoon of practice, a freelance data analyst named Ingrid wants to clear out the cloud resources she made. Her terminal has been on a shared screen the whole time, and she would also like her secret credential to stay off it.

The CLAUDE.md of "Ship Your First Managed Agent", the Claude Managed Agents workshop in anthropics/cwc-workshops, gives Claude Code a rule for each concern. On the API key: never print, log or paste it, and never put it in a prompt, an event or a resource.

On tidying up, Claude Code is told not to delete or archive anything through the API itself. The workshop has a script that does that safely:

```
python cleanup.py
```

`cleanup.py` is one of the workshop's fixed files, so Claude Code is also told not to edit it.